**Q: We serve a supported Opus model through our gateway under a short in-house alias. Why is the model menu missing in Claude for Outlook?**

Outlook reads the model family and version from the model ID, so what the alias routes to isn't enough. On an LLM gateway using the default `gateway_api_format: anthropic`, and on Foundry direct, Claude for Outlook shows no model menu when the connection offers no model under an ID that Outlook accepts.

A gateway alias must include the whole Anthropic model ID of the supported model it routes to, as `prod-claude-opus-4-8` and `claude-sonnet-5-eu` do. On Foundry direct, the deployment needs its default name, such as `claude-opus-4-8`. The model itself must be Claude Opus 4.7 or later, or Claude Sonnet 5 or later.